Anyone holding an application's token gets it accepted by a self-hosted Claude Managed Agents server once that application's client ID is listed as an audience. Listing the ID is how you reuse tokens that the application already has, but do it only if they are sent to no other place. The list is `audiences`, a required field of the OpenID Connect issuer's entry in `auth.issuers`, and it sets the values that the `aud` claim of a token can carry.